Asking Claude to post into a different Slack channel is not a way to borrow that channel's credentials. The access and instructions in effect belong to the channel where the person asked, and the destination's are not used. A request typed in a private channel won't lead to a post outside it, and a private channel can't be the destination of something asked in another place. These are Claude Tag's rules for posting between channels.